**Questions and answers: Claude memory import and export on Team and Enterprise plans**

*Can members of our organization import memory from another AI provider?*
Team and Enterprise plans support memory imports on the web and Claude Desktop, as do Free, Pro, Max, and Ultra. The exception is an Enterprise organization on the legacy memory experience, where imports aren't currently available. The feature is experimental, and imported memories may not always be incorporated.

*Is the new memory experience limited to certain plans?*
No. The improved experience for memory from chats is on every plan: Free, Pro, Max, Ultra, Team, and Enterprise. A small number of users across those plans remain on the legacy experience.

*How does a member tell which experience they have?*
Legacy users find Memory inside Settings > Capabilities, or, in the updated Settings layout, a setting called "Generate memory from chat history." Users of the new experience have Settings > Memory, or, in the updated layout, "Generate memory from chats" in Settings > Your Claude.

*A member on the new experience can't find the Export memory option. Why?*
On Team and Enterprise plans the option is shown to users only if "Allow members to export their own data" is on for the organization. It is also hidden when memory is off or when data export is blocked.

*I'm an owner and don't see it either.*
Owners on Team and Enterprise plans don't see the option.

*What does the export produce for those who have it?*
Selecting "Export" next to Export memory, in Settings > Your Claude on the web or Claude Desktop, downloads the member's memory as a .zip of Markdown files.